Consider an export job, run as an async tool through the Claude API, that has reported back three times before the conversation reaches its token trigger and is summarized by threshold compaction (beta). Whether the first two reports were marked as in progress is irrelevant. Look at the third, since it is the last one ahead of the summary. The job is treated as still going at the `compaction` block exactly when this latest `tool_result` block has `status: "running"`.